`external_key_id` is a string-or-null field of a Workspace in the Claude API's beta Create Workspace endpoint (`POST /v1/organizations/workspaces`). It holds the ID of the customer-managed encryption key (CMEK) configuration to use for that Workspace. When it is set, data stored for the Workspace is encrypted with the referenced key. Key configurations are created with the External Keys API, and the field can be set only if CMEK is enabled for the organization. An attached key can't later be detached or replaced.